A programming instructor is preparing a short demonstration of chatting with Claude Code through a web page. She doesn't want to obtain tokens or sign up with an outside provider just for the demo, and she also wants to know whether the chat restricts who may use it.

Fakechat, a plugin in the Claude plugin marketplace, answers both points in one line of its listing: "No tokens, no access control, no third-party service." The first and last items remove the setup she hoped to avoid, because the iMessage-style chat runs on localhost, her own machine, with no token and no external service involved. The middle item is a limit she has to keep in mind: Fakechat has no access control. The plugin is described as a test surface for the channel notification flow in Claude Code.